"Effective spend limit" is the Spend Limits API's term for the limit that actually applies to a Claude Enterprise member's spend. The API resolves it from a hierarchy of scope levels. At the top sits the per-user override, a limit set on one individual, and it takes precedence whenever it exists. Without one, the member inherits a limit from their group, their seat tier or the organization-wide default. The group level comes into play only in organizations that use group-based limits. The API is limited to Claude Enterprise organizations.